**How many conversations to record, and in what format**

Between ten and thirty recorded conversations suffice to investigate preserved-thinking breaks, which occur when an application edits earlier turns on Claude models such as Claude Haiku 5.5 and the API rejects or drops later `thinking` blocks. No second dataset is needed for replay, since this set is also what gets sent back to the Claude API so that it can diagnose the breaks itself. Give every conversation a file of its own and write each request body on a separate line, in `.jsonl` format.